Some platforms need a build of `rg` (ripgrep) that differs from the one Claude Code uses. To have the sandbox run your build, give its path as `command` and, if arguments should be prepended, list them in the optional `args` array. These two fields make up the object called `sandbox.ripgrep`, whose scope is user settings (`~/.claude/settings.json`) or managed settings. For a binary at `/usr/local/bin/rg`:

```json
{"sandbox": {"ripgrep": {"command": "/usr/local/bin/rg"}}}
```